When a deployment of the Claude Office add-in runs into stale config, connect failures, or an add-in that is missing, there is a command meant for diagnosing the problem. It is `/debug`, included in Claude for Microsoft 365 Install, the Claude marketplace plugin that also generates the add-in's customized manifest and writes its per-user config.